To choose which workspaces an OpenTelemetry destination covers, a caller of the Claude API's beta Telemetry Destinations endpoints sets the coverage when creating the destination (`POST /v1/organizations/telemetry_destinations`) or when updating it (`POST /v1/organizations/telemetry_destinations/{destination_id}`). The request expresses the choice as `BetaTelemetryDestinationWorkspacesAllParams`, `BetaTelemetryDestinationWorkspacesIncludeParams` or `BetaTelemetryDestinationWorkspacesExcludeParams`. Together these three variants make up the request type `BetaTelemetryDestinationWorkspacesParams`.